**Using a session's URL to address a follow-up**

When all you have is the claude.ai/code URL of a running Claude Code cloud session, there is no need to extract an ID from it before sending a message from the terminal. The URL itself is accepted, and so is a bare ID starting with `session_` or `cse_`. This includes sessions on self-hosted environments (public beta, Team and Enterprise plans). Any of these values goes in the `<session-id>` position after `--cloud`:

```bash
claude -p "your message" --cloud <session-id>
```